Grading rules for a workout-plan generator have been shifting all afternoon. The coach behind the Claude-powered app first wanted rest days counted, then warm-ups, then dropped a rule about equipment, then partly restored it. He finally types "fine, go ahead", though it is unclear which version he means.

When agreement on an eval's inputs or grading method takes several rounds, the final version should be restated in one message and confirmed once more before anything is built on it. After many refinements, both sides easily lose track of what was actually agreed. The `/claude-api build-eval` interview, which produces a runnable eval of inputs, a runner and a grader, applies this to both of its sign-offs. The coach should therefore expect a single message listing rest days, warm-ups and the equipment rule as it now stands, and he should read it and give a clear yes or a correction.